**Plan: I click Request access for ZDR in the Bedrock console, then our admin finishes the Anthropic part on her own laptop. Will that work?**

Not through the console. On that route, AWS opens the Anthropic Verification Portal in your browser, and the AWS account has to be linked in that same browser within 10 minutes. The console path therefore suits the case where you are the admin who can accept the terms yourself.

Since your admin is a different person, request zero data retention (ZDR) access for Amazon Bedrock with the AWS CLI instead. It returns an application token, which you place in a portal link and send to her as a secret. The link works for an hour, and her 10 minutes begin when the portal opens.